`PROBE_JS_URL` and `PROBE_WASM_URL` are Zoom Probe SDK variables listed in the environment variables hub of the Zoom plugin for Claude, the cross-product `.env` reference in anthropics/knowledge-work-plugins. Most keys in that hub point to Zoom Marketplace, but these two do not. Their values come from the Probe SDK assets hosted by your own app or CDN, or from bundler output paths.